Claude Managed Agents is available on Claude Platform on AWS, the offering that Anthropic operates and that customers reach through an AWS account. The supported pieces are agents, environments, sessions, scheduled deployments, credential vaults, memory stores, webhooks, multiagent orchestration, and self-hosted sandboxes. Sessions and self-hosted workers behave differently from first-party Claude Managed Agents in three areas: reauthentication of autonomous sessions, memory stores in self-hosted sandboxes, and the way self-hosted workers authenticate.